A week after handing Claude the job of keeping her grant applications on track, Noor, a research lab administrator, notices two things. Claude flagged a missing budget attachment, which was exactly right. It also overlooked that one partner's sign-off was overdue. She fixed that quietly herself and said nothing.

Staying quiet skips a step. When Claude Tag runs an ongoing job in a channel, the person is meant to correct Claude as it goes. That covers both cases: when Claude surfaces something useful, and when it misses something, say so in the thread and save the pattern.

Noor replies in the thread that the attachment catch was helpful and that overdue partner sign-offs should be flagged too, and she saves both patterns. In Claude Tag, corrections kept through memory and channel instructions are what teach Claude how a team thinks.